**`BetaBase64PDFBlockParam` and `READ_MAX_BYTES` have successors**

`BetaBase64PDFBlockParam` and `READ_MAX_BYTES` are 0.x names that break once the `anthropic` Python SDK 1.x is installed. The first is replaced by `BetaRequestDocumentBlockParam`, the second by `DEFAULT_MAX_FILE_BYTES`. Both are mechanical edits with no decision attached, so every reference in a Claude API project is switched to the new name.

```python
block: BetaBase64PDFBlockParam         # 0.x
block: BetaRequestDocumentBlockParam   # 1.x

limit = READ_MAX_BYTES                 # 0.x
limit = DEFAULT_MAX_FILE_BYTES         # 1.x
```